**Q: Filling in a feature comparison sheet. For credential vaults in Claude Managed Agents I have three blank cells: availability, zero data retention, transcript lifetime. What goes in them?**

Availability: vaults, which hold per-user credentials for third-party services, are in beta on the Claude API, on Claude Platform on AWS, and on Claude Models on Google Cloud (Anthropic managed). The status is beta on all three.

Zero data retention (ZDR): not eligible. The one exception is self-hosted Managed Agents under Legacy ZDR.

Transcript lifetime: until you delete them. Managed Agents sessions are stateful resources, so a session's transcript persists and is removed only when you delete it.